# Worked example: a Claude Code mod's pane comes up empty

A developer's mod, `first-mod`, draws a pane by returning a tree of elements from its `ui.render` hook. The pane shows nothing. An empty pane or band, or one showing Claude Code's usual content, means the returned tree didn't validate, so she looks for a `hook skipped` line. Her interactive session was started with `--plugin-dir`, which puts the line in the transcript:

```text
first-mod: ui.render hook skipped: returned the wrong shape (a tree Pane refuses: Box prop "flexDirection" must be one of row, column, row-reverse, column-reverse)
```

She sets `flexDirection` to `column`. Had the reason been truncated, searching the debug log for `a hook returned a tree that does not validate` would have shown the remainder.

Later the line says `refused:` straight after the site name, as in `ui.render (Pane) refused:`. This reports a tree over a size limit, as does `ui.render (<site>): the chain settled on a tree that does not validate` in the debug log. The fix is a smaller tree. If the transcript line opens with `hooks`, more than one loaded mod has a `ui.render` hook for the site, and all their trees need a look. On a release before v2.1.307 she would read it differently: `refused:` then covered any invalid tree at any site, ended `; the engine drew its own` for `Pane` and `AbovePrompt`, and the reason named the fix.

Her mod also draws a row above the prompt, where she sees:

```text
hooks: ui.render (AbovePrompt) refused: a row past the limits of the band; nothing was drawn
```

The rows don't fit the band's limits together. The ending overstates it, because the rows that fit still draw.